**Q: CMEK setup on Claude Platform on AWS: click-through only, or is there an API?**

Both routes exist. Customer-managed encryption keys (CMEK) can be registered and attached to a workspace in the Claude Console. The external key endpoints are available as well, and on Claude Platform on AWS they are authorized through IAM actions.

The key requirements hold on either route. The key must be a single-region AWS KMS key in the same AWS account and region as the workspace, and its policy must grant access to the `aws-external-anthropic.amazonaws.com` service principal. Validation happens implicitly during the attach call, so automation should expect key policy problems at attach time rather than at registration.